**Won't I be charged twice if my agent runs code in Claude Managed Agents, once for the session and once for container hours?**

You won't. The code execution tool has a container-hour billing model, but in Claude Managed Agents session runtime replaces it. Container hours are not billed separately on top of session runtime.

The time-based charge for a session is therefore session runtime: $0.08 USD per session-hour, measured to the millisecond while the session's status is `running`. Tokens are billed as well, at the standard rates of the model that the agent uses. If your cost model has a container-hours row for Managed Agents sessions, remove it. These are Anthropic's rates; on Amazon Bedrock, AWS bills the sessions instead.